**Secret scanning for repositories that use the Claude API**

Secret scanning is the practice of checking source control repositories for secrets that were committed by accident. Anthropic recommends doing it regularly and building it into the development workflow. For teams that use the Claude API, it catches and prevents the accidental exposure of Claude API keys, along with other sensitive information, in code repositories. Plaintext keys committed to public repositories are among the most frequent causes of API key leaks.